**Q: My MCP server runs on my laptop. Can I submit it to the Connectors Directory as is?**

No. A server submitted as an MCP connector to Claude's Connectors Directory has to be remote, which means hosted on the internet, and it has to be reachable over HTTPS. The developer portal at claude.ai/directory/manage asks for an `https://` URL when you choose **MCP connector**, and a local MCP server can't be submitted on its own.

You have two ways forward. You can host the server on the internet at an HTTPS address and submit it as a remote connector. Or, if the server is meant to stay local, include it in a plugin, which is how local MCP servers are distributed through the directory.